Which Cowork action changes what gets sent after a policy block? Editing does, provided the blocked message is the most recent one the user wrote, although any attached files are sent again with the edit. The action that changes nothing is **Restart from here**, since it resubmits the message in full and unaltered. A user who needs to drop a file or an older message chooses **New task**. The blocks in question are denials under Inference hooks, issued by a Claude Enterprise organization's AI security server before a request reaches Claude.